# Code review: Claude Code telemetry script for Prometheus

The change under review configures OpenTelemetry export for Claude Code v2.1.269 or later:

```bash
export CLAUDE_CODE_ENABLE_TELEMETRY=1
export OTEL_METRICS_EXPORTER=prometheus
export OTEL_METRICS_INCLUDE_REPOSITORY=true
```

The author wants cost per in-house subagent. As a follow-up, they plan to pin the repository URL, because HTTPS and SSH clones of the project report different URLs.

**Comment 1, on the exporter.** With `prometheus` as the only exporter, Claude Code drops the `USD`, `tokens`, and `s` units to keep the scrape valid Prometheus text format. That affects `claude_code.cost.usage`, `claude_code.token.usage`, and `claude_code.active_time.total`. The other five metrics are unitless counts already: `claude_code.session.count`, `claude_code.lines_of_code.count`, `claude_code.pull_request.count`, `claude_code.commit.count`, and `claude_code.code_edit_tool.decision`. Metric names don't change. A combined setting such as `otlp,prometheus` would keep the units.

**Comment 2, on subagent names.** The script won't give cost per in-house subagent yet. On the cost counter, `agent.name`, `skill.name`, `plugin.name`, `mcp_server.name`, and `mcp_tool.name` can hold a `"custom"` or `"third-party"` placeholder. Add this line to receive the real names:

```bash
export OTEL_LOG_TOOL_DETAILS=1
```

**Comment 3, on the follow-up.** Declaring a `vcs.*` key in `OTEL_RESOURCE_ATTRIBUTES` is the right way to replace a value that Claude Code derived from the `origin` remote. Once `vcs.repository.url.full` is declared, however, Claude Code reports only the declared keys. If any panel groups by `vcs.owner.name`, `vcs.repository.name`, or `vcs.provider.name`, declare those keys in the same variable.